**Worked example: reporting a violation in a response file**

A reviewer at a company using Enterprise Frontier Safeguards (beta) on Claude Platform receives Safety Case `rvc_01Hq3Zt8KpWv5NcR2yLbXs7D`, a request from Anthropic to investigate messages. Its `policy_categories` list contains `cyber`. The reviewer confirms the violation and answers without the Safety Cases API, by writing a response file to the Amazon S3 Case bucket at `review-responses/rvc_01Hq3Zt8KpWv5NcR2yLbXs7D.json`. In Google Cloud Storage the path would begin with `<organization ID>/`. The name repeats the `rvc_` ID held in `case_id`.

```json
{
  "schema_version": 1,
  "case_id": "rvc_01Hq3Zt8KpWv5NcR2yLbXs7D",
  "submitted_at": "2026-11-25T16:02:10Z",
  "determination": "violation",
  "policy_categories": ["cyber"],
  "verdicts": [
    {
      "item_id": "msg_01XFDUDYJgAACzvnptvVoYEL",
      "determination": "violation",
      "policy_category": "cyber"
    }
  ]
}
```

The first four fields are mandatory. `schema_version` accepts only the number `1`, `submitted_at` is an ISO 8601 time with an offset such as `Z`, and `determination` is `violation` or `no_violation` for the entire case. Beyond those, only `policy_categories` and `verdicts` are permitted, and an extra field invalidates the file.

Because the finding is `violation`, the reviewer lists between one and four confirmed categories without repeats. They come from the Safety Case's own `policy_categories`, with `other` available when none fits. Had the finding been `no_violation`, the field would be omitted or sent as an empty list.

The reviewer also chose to judge one message individually. `verdicts` is optional but can never be `null`. Each entry has an `item_id` and a `determination`, and a `violation` entry may add `policy_category`. Some messages can go unlisted, but each listed `item_id` must belong to the Safety Case and appear once.